A website login you stored in Claude is also available to Claude Duet, because the two share one set of saved logins. After receiving your message, Claude Duet can sign in unprompted, even in tasks it starts on your behalf, although an approval request is still possible. That behavior depends on the login's permission mode being "Always allow." The feature is a beta gradually reaching Pro, Max, and Ultra plans in the US, and it excludes Claude Duet in the Android and Windows apps.